`CLAUDE_ENV_FILE` is available to Claude Code `CwdChanged` hooks, which run when a shell command in the main conversation changes the working directory. Variables that the hook writes to that file carry over into subsequent Bash commands. They aren't permanent: Claude Code clears them when the next `CwdChanged` event occurs.